Letting the model decide how much reasoning to do, guided by a selectable effort level, is called adaptive thinking. That is the default setup in the Anthropic Computer Use Demo, the reference project in anthropics/claude-quickstarts where Claude controls a desktop computer. The model the demo pairs with adaptive thinking by default is the one its README calls the latest: Claude Opus 4.8, identified as `claude-opus-4-8`.